# Which command for a stuck Claude Code background session: `rm`, `respawn` or `attach`?

Three shell commands resolve many problems with Claude Code background sessions. The message you received determines which one applies.

| What Claude Code reports | Your goal | What to run |
| :- | :- | :- |
| The saved conversation is no longer on disk | Remove the row | `claude rm <id>` |
| The saved conversation is no longer on disk | Redo the task | `claude respawn <id>` |
| The terminal host process died | Continue the conversation | `claude attach <id>` |
| The worktree has unpushed commits | Delete but keep the commits | Push, then `claude rm <id>` |

**`claude respawn` starts over.** With the saved conversation gone, it runs the session's original prompt again as a fresh conversation.

**`claude attach` may take two tries.** If the session is already marked failed for a dead terminal host (the process that runs its terminal), attaching restarts it. If not, the command prints `Couldn't attach to <id> — This session's terminal host process died (the conversation is saved)` and exits. The next attempt prints `Session <id>'s terminal host died — restarting it on a fresh one…` and reopens the session. Rows running a shell command can't be restarted this way.

**`claude rm` can decline.** When one of the kept cases applies, the row and the worktree both stay, and the command names the reason. For unpushed commits, push until they are on a remote-tracking branch such as `origin/claude/fix-login`, then delete again. Pushing is also the route when the message says another finished session records the same worktree, since repeating the delete won't discard it.